**Step 9 of the Claude for Manufacturing `onboarding` skill: templates**

Step 9 of the `onboarding` skill, which configures the Claude for Manufacturing plugin for a plant, collects one real example of each of the five controlled documents. Claude is told to derive the template structure from that real example and never from a generic version. The skill explains the rule with the 8D report: "a customer-required 8D has a contractual shape, and a plausible substitute is worse than an admitted gap."